**Workflow run in Managed Agents: where's the "succeeded" event?**

The `workflow_run.*` family has no separate success event. Claude Managed Agents (beta) marks the end of a workflow run with `workflow_run.status_ended`, delivered on the session's stream when the session's agent has dynamic workflows turned on. To find out how the run ended, check the event's `result` and read its `type`. In C# and Go these are `Result` and `Type`.

The event also includes `workflow_run_id` (`workflowRunId` in Java, `workflowRunID` in PHP, `WorkflowRunID` in C# and Go), which tells you which run finished. If the run ended in error, `workflow_run.error` will have arrived before `workflow_run.status_ended`, with the same error.